The organization gate is the first of three gates that control connector access in Claude Enterprise, alongside the role gate and the member gate. It determines whether a connector, which gives Claude access to another application such as a ticket tracker, is available in the organization at all. An Owner or Primary Owner sets it. While this gate is closed, nobody sees the connector, regardless of role.